Once all posts are staged, the social-content-engine skill in Anthropic's Small Business plugin has Claude verify the HubSpot queue:

```
GET /marketing/v3/social/posts?status=SCHEDULED&campaignId=<campaign_id>
```

Results go into a table with date, channel, the first 60 characters of the caption, and status. Claude also provides the direct campaign URL, `https://app.hubspot.com/content/{portalId}/social/campaigns/{campaign_id}`, and tells the user: "Posts are scheduled and will publish automatically. You can cancel or edit any post in HubSpot before the send time."